# Code review: a formatting hook and an allowlist for Claude Code

**Change under review.** The author reports that code written by Claude Code fails CI on formatting, and that the team approves `bun run` commands many times a day. The PR adds a hook and two permission rules.

```
"PostToolUse": [
  {
    "matcher": "Write|Edit",
    "hooks": [{ "type": "command", "command": "bun run format || true" }]
  }
]
```

**Comment 1, on the hook.** Approved. Hooks in Claude Code run logic deterministically at points in the agent lifecycle, which suits formatting. `PostToolUse` with the matcher `Write|Edit` auto-formats code after writes and edits, and this is the common pattern for preventing CI failures.

**Comment 2, on follow-ups.** Two more common patterns could be separate PRs. A `PreToolUse` hook can log every bash command that the model runs, and a `SessionStart` hook can load context dynamically each time Claude starts. You can ask Claude to add either one.

**Comment 3, on the rules `"Bash(bun run *)"` and `"Edit(/docs/**)"`.** Both use the wildcard syntax that `/permissions` supports. Checking them into the team's `.claude/settings.json` gives fewer prompts and an auditable allowlist, which is why this approach is recommended over skipping permissions entirely.

**Comment 4, answering the author's question.** These rules do not replace the defaults. A small set of safe commands is pre-approved out of the box, and everything added through `/permissions` is additive to that baseline. The permission system as a whole layers prompt-injection detection, static analysis, sandboxing and human oversight.